**Q: Curious about startup order. In the gap before Claude Desktop downloads the Enterprise Admin Console's configuration, which settings are in force? Could an auto-update slip through?**

During that gap at launch, the app applies what it kept of the last download from the console. It doesn't apply the managed profile's values.

From Claude Desktop 7.37095.0, what the device keeps includes the console's **Block auto-updates** switch if it was turned on, so updates stay blocked at launch before the new configuration arrives. If the switch was off, nothing from the console blocks updates before the app downloads the configuration.